A legal team may need to look something up in its store of contracts, check on or open a legal request, or get help with a complicated question. Claude can handle the first two tasks and hand the third to an AI legal agent once it is linked to the team's Chamelio account through the Chamelio connector on the Claude marketplace.